**Connected fine, then the first search failed**

Rafael's design studio allows only approved computers. A freelancer linked her work account to Claude from a home desktop without complaint, but her first OneDrive search failed.

Claude's Microsoft 365 connector supports device compliance policies in Microsoft Conditional Access, with different timing. In Anthropic's testing, the policy is evaluated against the device the member connects from. A device that doesn't meet it isn't stopped at the connect screen; requests fail from the first tool call. The connection carries that device record, and ongoing access is checked against the record, not the device in use, until the member reconnects. The most recent connection counts. Rafael should keep the policy assigned to the Claude applications, since excluding them removes the check. He shouldn't change it to require a compliant device or MFA, which can make the device requirement unreliable.